**Why a read-only or sandboxed command can wait or be blocked in Claude Code**

A shell command that only reads, or one that runs in the sandbox, may still pause before running and may end up blocked. This happens in Claude Code's auto mode when its classifier review is performed server-side: those commands are held for the review too, and a flag from it stops them. The behavior dates from Claude Code 2.1.281, released on September 23, 2026.